An engineering manager at a logistics startup keeps a simple team wiki page listing every add-on the developers use and the functions each one gives their assistant. One developer has proposed an add-on for looking up messaging and voice documentation, and the manager needs the exact names for the entry.

The add-on is the Twilio plugin from the Claude marketplace, and its listing shows two tools. A tool here is a named function that the plugin makes available to Claude. The two are:

```
twilio__search
twilio__retrieve
```

Both names begin with `twilio` followed by two underscores. The manager can add some context to the wiki entry from the same listing: the plugin works inside Claude and Claude Code, it draws on Twilio's docs and API specs across 1,800+ endpoints, it needs no sign-in, and it only reads documentation.